**The fundraising skills in Claude for Nonprofits**

At many nonprofits, the person who runs the programs also raises the money and writes every letter, proposal and report. Claude for Nonprofits offers a plugin of fundraising skills, used in Claude Cowork, that takes on the first pass of this work. Each skill has a slash name, such as `/grant-reporting`, and handles particular fundraising tasks. Together the skills cover jobs like these:

- finding funders that give to the organization's cause
- checking what those funders require for eligibility
- carrying figures from past proposals into a new draft
- choosing a story for an appeal
- comparing outcomes and spending with an award letter

The working pattern stays the same from task to task. A staff member describes the job and shares the organization's documents. Claude then prepares a draft, cites its sources and reports what is missing. The result is a first pass, so the staff member reviews it before putting it to use.

Two pieces of setup come first, and they are done once. The `/where-things-live` skill produces a map of where the organization keeps each kind of record, and the `/org-voice-guide` skill produces a voice guide that describes the organization's writing style. Every other skill in the plugin draws on both.

The map changes how later conversations begin. Once it exists, the other skills consult it before they ask where a record is kept. A development director no longer has to repeat in each chat that gift records sit in the donor database and grant files sit on the shared drive. The map carries over to later chats only when memory is turned on.